**`Authorization` header on Archive Session Thread (Claude API)**

The `Authorization` header carries the credential in the Claude API example for Archive Session Thread, the Managed Agents beta endpoint that archives a thread in a session. At `api.anthropic.com` the API key is passed as a bearer token:

```bash
-H "Authorization: Bearer $ANTHROPIC_API_KEY"
```

The word `Bearer` comes first, followed by the key itself, which the shell reads from the `ANTHROPIC_API_KEY` variable because the header is written in double quotes.